**Worked example: opening an investigation matter with `/employment-legal:investigation-open`**

Suppose an in-house attorney has received a harassment complaint about a manager in the company's Austin office. The attorney uses the Employment Counsel plugin (`employment-legal`) from Anthropic's anthropics/claude-for-legal repository and enters the command with a one-line summary, matching the example that the skill itself gives:

```
/employment-legal:investigation-open
Harassment complaint filed against a manager in the Austin office.
```

The summary fits the skill's argument hint, "[brief description of the allegation]". It is optional. Had the attorney entered the command alone, the skill would ask for details:

```
/employment-legal:investigation-open
```

From here the `investigation-open` skill gives Claude three numbered instructions.

1. Load the plugin configuration at `~/.claude/plugins/config/claude-for-legal/employment-legal/CLAUDE.md`. According to the plugin's README, this is where the user's configuration is stored, and it survives plugin updates.
2. Load the `internal-investigation` reference skill and run its Mode 1, which is named Open.
3. Warn before overwriting if a matter with the same slug (the short name identifying a matter) already exists. If an earlier matter carries the same slug as the new Austin matter, Claude is to warn the attorney before replacing it.

The work the skill is meant to do for the Austin complaint is to open it as a new investigation matter, which means running intake, generating the sources checklist and creating the persistent investigation log.